`unmapped.actor.type` shows how the `unmapped` object works when Anthropic Compliance API Security posture activities are mapped to Open Cybersecurity Schema Framework (OCSF) 1.6.0: `actor.type` is copied there unchanged, under the name it has in the Activity Feed. Every field without an OCSF attribute is treated that way, including fields your handler does not recognize. A field that is absent or `null` is different, and its OCSF attribute is left out.

```json
{
  "unmapped": {
    "actor": { "type": "user_actor" }
  }
}
```